An operations engineer at a tax-preparation service is planning capacity for filing season. Traffic is split between Claude Fable 5 and Claude Fable 5.1, throttling hits both together, and he is considering sending some load to Claude Fable 5.2.

The joint throttling has a plain cause: on Claude Platform, Claude Fable 5.1 and Claude Fable 5 share one rate-limit pool. Claude Fable 5.2 (`claude-fable-5-2`) has its own rate limit, separate from that pool, so requests moved to it stop counting against the shared one.

Two limits belong in his plan. Priority Tier is unavailable on Claude Fable 5.2, and Claude Fable 5.1 lacks it as well. Also, structured outputs on Claude Fable 5.2 are not available in a CMEK organization, so he should check whether his organization is one before moving any endpoint that depends on them.